From first request to final answer, handling several tool calls by hand in the Claude API Python SDK goes in this order. Set `ANTHROPIC_API_KEY`, create `client = Anthropic()`, and send the request below. Produce a `tool_result` for every `tool_use` block returned. Append `response.content` to `messages` as the assistant turn, then a single user message with all results. Sending the same request again yields the answer. This sequence is the manual pattern for parallel tool use.

```python
response = client.messages.create(
    model="claude-opus-5-6", max_tokens=1024, messages=messages, tools=tools
)
```